**`exclude_tools` for agents on Claude Opus 5.6**

`exclude_tools` is an option of context editing (beta) where you list tools whose results the agent still needs. It gains importance on Claude Opus 5.6. Claude 5.5 and earlier models are warned before context editing clears tool results, while Claude Opus 5.6 receives no such warning. After migrating, first verify that the agent stores what it needs before clearing happens, with the memory tool for instance. If it fails to do so, name the tools that return those results in `exclude_tools`.